**A Google Cloud bill with conversations under Anthropic's Commercial Terms**

Who charges for inference and whose terms cover the conversation can be two different companies in Claude Desktop on 3P, the third-party mode where the customer sets the inference provider. When the charges come from Google Cloud but Anthropic receives the conversations and its Commercial Terms of Service govern them, the configured provider is Claude Models on Google Cloud (Anthropic managed).